**Telling Claude who wrote the text that a tool returns**

A tool on the Claude API may hand Claude words from an outside party, and those words could be dressed up as an approval or as another call's result. One way to reduce the danger is to have the application's code note the text's provenance inside the result that carries it, such as identifying it as an outside sender's email body. Labeling the origin of third-party text this way is a partial defense, used alongside checks in code.